**The `claude remote-control` subcommand**

`claude remote-control` is a Claude Code subcommand that was added for external builds in version 2.1.51, released February 24, 2026. It enabled local environment serving for all users.

```bash
claude remote-control
```

The following day, Claude Code 2.1.58 (February 25, 2026) expanded the Remote Control feature to more users.